**Copyright and license of references/math.md**

`references/math.md`, the math reference file of the `k12-check-for-understanding` skill in Anthropic's `k12-teacher-skills` GitHub repository, ends with its copyright and license line. It names two copyright holders, Anthropic, PBC and Learning Commons, with both notices dated 2026, and gives the license as Apache-2.0. The line reads:

```
Copyright 2026 Anthropic, PBC · Copyright 2026 Learning Commons · SPDX-License-Identifier: Apache-2.0
```